A freelancer has finished her contract on a wine-label copywriting tool. The lead developer removes her from the Claude Console and assumes that this also ends her view of the tool's exported traces.

The monitoring vendor's user list is the place to check. With OpenTelemetry export from the Claude API, spans (trace records) go to a destination, the OTLP endpoint that the organization specified. After delivery, the data is held by the chosen service, outside Anthropic, and that service's retention and access controls apply. Who can read the traces and how long they are kept are both settled in that service.

Client-side tracing takes a different route. SDK spans go directly from the developer's environment to the exporter, so the lead also checks where the app's exporter sends them.